**Briefing: the Lusha Talent Sourcing plugin for Claude**

Lusha Talent Sourcing is a plugin listed in the Claude marketplace on claude.com. Its listing describes its purpose in one line: "Find best-fit talent, get verified contact details, and see who may be open to a move." That line is the listing's own claim, and its last part is worded as a possibility. It speaks of people who may be open to a move, not of people who are certain to be.

The plugin is made of two kinds of parts. The first is a connector, which carries the same name as the plugin, Lusha Talent Sourcing, and connects to mcp-hr.lusha.com. The second is a set of skills, each listed with a statement of the job it does and the requests it is meant for. There are three of them:

- keep-a-list-live
- leadership-change-sourcing
- source-movable-talent

One of the three, leadership-change-sourcing, starts from an event at the top of an organization. According to the listing, it finds people whose position changed because a senior leader above them left or was replaced. The people it looks for are therefore those who sat below the leader who departed or was replaced. The listing says to use this skill when the user asks who is in play after a leadership change, or when the user asks about executive departures.